Members of a homeowners' energy club type requests into a plain text box, and none of them knows what powers the slide generation behind it. The developer considers rewriting every request so that it names the slide-making capability explicitly.

That rewrite is unnecessary. With Agent Skills in the Claude Messages API, Claude matches the task to the relevant Skill automatically. The developer's part is to make the Skill available in `container.skills` and to enable code execution, which Skills require:

```python
response = client.messages.create(
    model="claude-opus-5-6",
    max_tokens=16000,
    container={
        "skills": [{"type": "anthropic", "skill_id": "pptx", "version": "latest"}]
    },
    messages=[{"role": "user", "content": "Create a presentation about renewable energy with 5 slides"}],
    tools=[{"type": "code_execution_20260521", "name": "code_execution"}],
)
```

In this Python SDK call, the prompt never mentions a Skill. Because it asks for a presentation, `claude-opus-5-6` determines that the PowerPoint Skill applies.